**Generating Go tool wiring from a template: is "Of" + struct name reliable?**

*My code generator takes an Anthropic tool struct name, drops `Param`, and prefixes `Of` to get the `ToolUnionParam` field. Can I trust that pattern?*

Only for some tools, so use a lookup table instead. These are four pairings in the Anthropic Go SDK:

| Tool | `ToolUnionParam` field | Struct | Pattern holds? |
|---|---|---|---|
| Web search | `OfWebSearchTool20260318` | `WebSearchTool20260318Param` | yes |
| Code execution | `OfCodeExecutionTool20260120` | `CodeExecutionTool20260120Param` | yes |
| Bash | `OfBashTool20250124` | `ToolBash20250124Param` | no |
| Text editor | `OfTextEditor20250728` | `ToolTextEditor20250728Param` | no |

Bash swaps the word order between the struct (`ToolBash`) and the field (`BashTool`). The text editor struct starts with `Tool`, while its union field omits that word entirely.